At a university admissions office, a Go prototype answers applicants' questions with Claude through Microsoft Foundry. The developer has an API key for local testing, while the IT group plans to use Microsoft Entra ID for the deployed version.

One package in the Anthropic Go SDK handles both arrangements:

```go
import "github.com/anthropics/anthropic-sdk-go/v2/foundry"
```

The client is constructed with `foundry.NewClient(cfg)`, where `cfg` is a `foundry.ClientConfig` value. The config needs a credential and a resource. For local testing, the developer sets `APIKey` and `Resource`. For Microsoft Entra ID, `AzureADTokenProvider` takes the place of `APIKey`, and `Resource` is still set.

The key and the resource can also come from outside the code: setting the `ANTHROPIC_FOUNDRY_API_KEY` and `ANTHROPIC_FOUNDRY_RESOURCE` environment variables is the alternative to filling in those config fields.